**A sample app for collaborative Zoom Apps**

Developers who want a sample to look at while building a collaborative Zoom App, one where meeting participants interact with the same shared state, get a link from the Collaborative Apps guide in the Zoom plugin for Claude, part of Anthropic's knowledge-work-plugins GitHub repository. The guide lists one sample app, hosted on GitHub under the zoom account: https://github.com/zoom/zoomapps-texteditor-vuejs.